The prebuilt self-hosted workers of Claude Managed Agents ship in four places: the `ant` CLI, the Python SDK, the TypeScript SDK and the Go SDK. They belong to the self-hosted sandboxes feature, in which tool calls run on your own infrastructure while Claude still runs on Anthropic's side. Each worker has two duties. It claims sessions from a self-hosted environment, and it runs the tool calls of those sessions.